# Briefing: What Three Cybersecurity Listings Say They Build

**Subject:** Trail of Bits, Uptycs and Vanta, three companies tagged Cybersecurity in Anthropic's Powered by Claude directory, a curated list on claude.com of businesses that use Claude.

**Summary:** Each company describes a different product of its work with Claude: research tools, an investigation assistant, and a compliance interface.

**Trail of Bits builds and improves tools.** The company writes, "We develop custom tools targeting specific vulnerabilities," and it adds that it improves traditional security tools. Fuzzing, rules-based analysis, and secure software configurations are the examples it offers of the traditional tools it works on.

**Uptycs offers an assistant on top of unified data.** Listed under Data and analytics as well as Cybersecurity, Uptycs delivers an AI security assistant powered by Claude. A centralized security data lake sits at the center of its platform and unifies CNAPP and XDR, two kinds of security tooling that the entry gives only as abbreviations. The listing says that this arrangement enables investigations driven by natural conversation.

**Vanta opens compliance records to direct questions.** Its integration with Claude runs through the Model Context Protocol. According to Vanta's entry, the integration lets users do three things:

1. Query audits, controls, and evidence directly.
2. Automate reporting.
3. Accelerate audits.

The entry claims these abilities make trust management "faster, more transparent, and accessible to both technical and non-technical stakeholders."

**Attribution:** These descriptions come from each company's listing and report what that listing says about the company's work.